Two contributors to the Model Context Protocol (MCP) were arguing. Amara believed every conversation should be open without exception, while Felix thought the write-up duties and the split between chat, forum and tracker were bureaucracy.

The rationale in SEP-994 (created 2025-07-17), MCP's communication practices proposal, answers both by balancing openness with practicality. Communication is public by default, which maximizes transparency and community participation. It goes private when necessary, to protect security and personal matters, and this is the limit on Amara's view. For Felix, the proposal gives two reasons: separating the channels keeps discussions organized and searchable, and requiring documentation ensures that decisions are preserved and can be discovered later.